Every agent in Claude Managed Agents must have a label that people can read, and that string goes in `name`. Other text and annotations are up to the developer. The system prompt is passed as a string in `system`. A sentence explaining what the agent is belongs in the `description` string. Values of the developer's own choosing, for example a stage and a ticket number, are attached as key-value pairs:

```json
{"metadata": {"stage": "staging", "ticket": "OPS-41"}}
```

That object is `metadata`, optional like `system` and `description`.